To work out why Claude API calls were rejected, the developer of an esports match-recap bot searches exception text for three-digit numbers. The trick is fragile, and it gives her no view of the headers that the server sent back.

The Anthropic Python SDK exposes both directly on `APIStatusError`, the exception raised when the API returns an error response. Its `status_code` holds the status, and its `response` holds the raw `httpx2.Response`, headers included:

```python
import anthropic

client = anthropic.Anthropic()
try:
    client.messages.create(
        max_tokens=1024,
        messages=[{"role": "user", "content": "Recap the final round."}],
        model="claude-opus-5-6",
    )
except anthropic.APIStatusError as e:
    print(e.status_code)
    print(e.response.headers)
```

Her bot can now branch on `e.status_code` without parsing strings. This class applies when the API actually replied with an error. Failures to reach the API, and timeouts, raise `APIConnectionError` or its subclass `APITimeoutError`.